**Four mistaken beliefs about Claude's text editor tool, corrected**

*Belief: the tool only helps Claude describe edits.*
The text editor tool, whose schema Anthropic defines, gives Claude hands-on access through view, create and edit operations on text files. A supported model such as `claude-opus-5-6` can use it to get a bug fixed in the file itself instead of merely suggesting a patch.

*Belief: declaring the tool in a Messages API request makes file operations happen automatically.*
The tool is client-side. Claude produces `tool_use` requests, which are structured content blocks naming a command, while the developer's application carries out the reads and edits in its own environment and returns what happened.

*Belief: `max_characters` makes the API shorten large files.*
This optional parameter in the tool definition controls truncation when large files are viewed, but the application applies it. On a `view` command, the application extracts the path, reads the file or lists the directory, trims file contents to the configured length, and replies with a `tool_result` content block in a new `user` message. In Python, the file case can be as small as this:

```python
def view_file(path, max_characters=None):
    with open(path) as f:
        text = f.read()
    if max_characters is not None:
        text = text[:max_characters]
    return text
```

The parameter also has a version floor: it is compatible with `text_editor_20250728` and later, and not with earlier versions of the tool.

*Belief: zero data retention (ZDR) covers the tool without conditions.*
The text editor tool is ZDR eligible as a client-side tool that runs in the developer's environment. That eligibility carries an exception, since restrictions apply to Covered Models.